`project_number`, a field of `provider_config`, tells the Admin API which Google Cloud project will hold the bucket for Enterprise Frontier Safeguards (beta) customer-owned storage. It takes the project's number written as a string, and Anthropic refuses a project ID in its place. The neighboring `type` field is `gcp`. Both are sent when you register an External Storage, Anthropic's record of your bucket. In a Python SDK request, the `provider_config` value looks like this:

```python
provider_config = {
    "type": "gcp",
    "project_number": "123456789012",
    "bucket_name": "acme-claude-retention",
    "region": "us-east5",
}
```